AI Agents for GoHighLevel is a MakeBox plugin listed in the Claude plugin marketplace. It lets a user see what their GoHighLevel chat, phone and studio AI agents do, write clear instructions for them, and set their hours, follow-ups and actions. The plugin also checks the answers that agents really give, and it switches an agent on only after the user says yes.